**Q: When the deal-sourcing skill finishes researching, what do I get back, and how long a list should I expect?**

You get a shortlist. The deal-sourcing skill, in the private-equity plugin of anthropics/financial-services, specifies these details for each company at the end of its discovery step:

- name
- description
- estimated revenue or size
- location
- founder/CEO name
- website
- why the company fits the investment thesis

Expect a short list. The skill tells Claude to prioritize quality over quantity, in its words "5 well-researched targets beat 20 generic ones". In its example interaction, a request for Texas industrial services companies produces a shortlist of 5-8 companies with key details.